Last season's notes seem to have vanished from a sports league scheduler's dashboard. The developer froze that collection when the season ended, and now the script that prints every collection skips it.

Nothing was lost. In Claude Managed Agents, a memory store (beta) holds an agent's notes across sessions, and listing the stores in a workspace leaves out archived ones by default. Setting `include_archived` to `true` brings them into the results. The parameter is `includeArchived` in Java and PHP and `IncludeArchived` in C# and Go. The Python version:

```python
for memory_store in client.beta.memory_stores.list(include_archived=True):
    print(memory_store.id, memory_store.name, memory_store.archived_at)
```

Each result exposes `id`, `name`, and `archived_at`, which is enough for the dashboard to show last season beside the current one. Seeing an archived store in the list doesn't reactivate it: it stays read-only, and there is no unarchive.